`supervisor-review-queue`, the professor's approval queue in Anthropic's legal-clinic plugin, begins by checking the supervision style in the clinic's `CLAUDE.md`. If the style is not "formal review queue", the skill instructs Claude to respond with this template, filling in the brackets:

```
The clinic is set up for [flags/lighter-touch] supervision — there's no formal queue. [Professor] reviews through [the clinic's existing structure]. To switch to a formal queue, edit CLAUDE.md → Supervision style.
```

The flag triggers are read and the queue workflow proceeds only when the formal queue is enabled.